**When the sponsor is also the approver in MCP**

Most roles in the Model Context Protocol (MCP) project are approved by a group: existing Members approve new Members by not objecting, and Core Maintainers approve Maintainers. One role works differently, because a single Core Maintainer or Lead Maintainer sponsors the candidate and then approves the appointment personally. That role is Community Moderator, which enforces the Code of Conduct and handles incidents.